**Surfaces that can publish Claude Code artifacts**

Claude Code artifacts, live pages published from a session to claude.ai, can be published from the Claude Code CLI, the VS Code extension, the Claude desktop app version 1.13576.0 or later, or a cloud session. Claude Tag sessions can also publish when both Claude Tag and artifacts are enabled for the organization. Sessions served by `claude remote-control` can publish when you started the session yourself, which requires Claude Code v2.1.281 or later.